**Q:** If Claude sends back a reply that's slightly off, I figured the Rust SDK's helpers would tidy it up for me before it goes into my next request. Do they?

**A:** By default they don't. The CLAUDE.md of anthropic-sdk-rust, Anthropic's Rust client library for the Claude API, says a helper does not clean up, guess or repair unless its docs say so. A reply, meaning the model's message, goes back into a request as it came, and one that does not fit its type is an error. Costs are kept in view as well: a cost is asked for at the call, as with `accumulate()`, and anything that clones or buffers says so in its docs.